**Which environment variable does MCP tunnel setup read its token from under Docker Compose? And can I run it from whichever host I'm on?**

The variable is `API_TOKEN`. From the deployment directory of your Claude Enterprise MCP tunnel install, run the following and paste the setup token at the prompt:

```bash
(
  printf 'Setup token: '; read -rs API_TOKEN; echo
  export API_TOKEN
  docker compose run --rm -T -e API_TOKEN setup </dev/null
)
```

A successful run's log ends with `init completed successfully`.

The host matters: use the first host only. Run on a host you added later, setup can put a second certificate authority (CA) on the tunnel and replace that host's certificate. If the tunnel is a research preview one, these instructions require release 3.0.0 or later.